**What Cooke runs on Claude and monday.com**

Cooke, the family-owned seafood company from New Brunswick, uses Claude and monday.com together for three areas of work: project delivery, resource management, and contract management. monday.com is a work management platform that rebuilt its product around people and AI agents working together, with Claude at the core. Anthropic reported Cooke's use of the two products in an article dated August 20, 2026.